**Q: Finished setting up Claude for Government. Where do I find the seat tiers now?**

Select **Switch to org view** in the page footer, then go to **People > Tiers**. That is where you see or change your seat tiers once setup is over. Seat tiers in Claude for Government set each person's spend limits, so **People > Tiers** is the place to look when you want to review those limits or adjust them. The switch comes first: the path starts from the footer control that takes you to the org view, and **People > Tiers** follows from there.